**Did the BCI webinar cover integrations or rollout advice?**

It covered both. The on-demand webinar from Anthropic and British Columbia Investment Management Corporation (BCI) about Claude's Financial Analysis Solution included a close look at financial MCP integrations, listed under the topic "MCP ecosystem power." Anthropic says that these integrations create seamless research workflows and transform how research is done. On rollout, the session presented implementation best practices, which Anthropic describes as "Proven strategies for deploying advanced financial analysis solutions at scale." The webinar is titled "Transforming Financial Analysis at scale: How BCI leverages Claude's Financial Analysis solution."